A pottery studio's class sign-up page keeps one constant, `https://auth.claude.com`, for its Claude login, and its developer plans to reuse it when checking who issued the callback. That comparison would never pass. In Sign in with Claude (a Beta Service), the `iss` query parameter names the sign-in's issuer, and the issuer isn't the host that sent the redirect.

The browser does come back from `auth.claude.com`, but `iss` must be exactly `https://identity.anthropic.com/users`. In the raw URL it appears encoded, as `https%3A%2F%2Fidentity.anthropic.com%2Fusers`, so the comparison is made after URL decoding. This Python check uses `params`, the decoded query parameters:

```python
if params.get("iss") != "https://identity.anthropic.com/users":
    raise ValueError("iss does not match")  # redirect to your error page
```

It runs after the `state` check. A missing `iss` fails just as a wrong one does, and the app redirects to an error page.